**Effort rules under `"disabled"` and `"between_tools"`**

`"disabled"` and `"between_tools"` are the thinking types that turn thinking off in the Claude API, and on some models they bring two limits on `output_config.effort`. First, `xhigh` and `max` return a 400 `invalid_request_error`. Second, a mid-conversation change of effort returns a 400, prefixed with the position of the message that set the new level:

```text
messages.N: output_config.effort 'low' differs from the 'high' in effect before it; effort cannot change when thinking is disabled on this model. Use effort 'high', or enable thinking.
```

Keeping thinking off means holding one level, `high` or below.